Voice mode is one example of activity that the Claude Enterprise Analytics API can still report under chat or Cowork for users of Chat and Cowork unified, the experience that brings Cowork's features into claude.ai chat. Two days can also show a user's activity divided between products: the day the user starts using Chat and Cowork unified, and the day it is turned off for them. The API does not guarantee how activity is split.